**Customer use project link on Claude Models on Google Cloud (Google managed)**

A project linked for **Customer use** might be needed on Claude Models on Google Cloud (Google managed) before the Verification Portal shows the Platform Zero Data Retention terms. Ask your Anthropic account team which project to link, and see the guidance titled "Keep ZDR off a Google Cloud project." More generally, whenever the portal doesn't show the terms, ask the account team before you continue.